A machine learning lead at a logistics company wants her team to train one model across several sites. She knows the work has several stages: adapting existing training scripts, working out why runs break, tuning results, and writing them up. She wonders whether Claude has anything ready-made for this kind of project.

The Claude marketplace on claude.com lists a plugin called NVIDIA FLARE. It supplies skills for NVIDIA FLARE, abbreviated NVFLARE in the skill descriptions. According to the listing, those skills cover federated learning conversion, job diagnosis, federated statistics, and Auto-FL optimization and reporting. Her stages of adapting code, troubleshooting, tuning and reporting line up with conversion, diagnosis, optimization and reporting.

To get it, she opens the listing at https://claude.com/marketplace/plugins/nvidia-flare and uses the "Add to Claude" link on that page.